**Q: I assume Emergent got its results by adding lots of guardrails and keeping Claude tightly restricted. True?**

Emergent's CEO tells it the other way around. Mukund Jha says in Anthropic's case study that the bigger challenge was learning to trust Claude. The team kept wanting to constrain it, add guardrails and limit its capabilities. In his words, they then realized that "Claude performs better with more freedom, not less." Emergent responded by giving Claude full access to virtual machines. This is Jha's conclusion from building Emergent's coding agents, and the case study does not identify the Claude version involved.